Approval for paid work does not carry over from one scope to the next. If a user sets a budget for timing a Claude API application, runs proceed within that amount, and going past it takes fresh consent. With no budget and no yes, nothing billed runs. If the same user agrees to move into a sibling guide, that agreement only begins it, and its billed runs and sign-offs are approved separately. `/claude-api latency-optimize` in the claude-api skill handles spending this way.